An empty summary, a 70-character label, or an XML tag in either field would each break the rules for a custom Agent Skill on the Claude API. The label must be 64 characters or fewer, built from lowercase letters, numbers and hyphens alone, and free of `claude` and `anthropic`, which are reserved. The summary needs some text and no more than 1,024 characters. These two values are `name` and `description` in the YAML frontmatter of `SKILL.md`.